Subscribers to a price-comparison service get a monthly allowance of page lookups. To enforce it, the backend loops through every block of Claude's reply and tallies the ones that look like page reads.

The Messages API reports this number directly. When a request uses the web fetch tool, which retrieves webpages and PDFs for Claude, the response's `usage` object gives the number of fetches in `server_tool_use.web_fetch_requests`:

```json
{
  "usage": {
    "input_tokens": 25039,
    "output_tokens": 931,
    "cache_read_input_tokens": 0,
    "cache_creation_input_tokens": 0,
    "server_tool_use": {
      "web_fetch_requests": 1
    }
  }
}
```

The backend can subtract `usage.server_tool_use.web_fetch_requests` from the subscriber's allowance after each response. The same object lists `input_tokens`, `output_tokens`, `cache_read_input_tokens` and `cache_creation_input_tokens`. Those token fields are the ones tied to cost, because web fetch on the Claude API has no charge beyond standard token costs.